`zoom_events_coeditor:write` and `zoom_events_coeditors:read` are the Zoom Events classic OAuth scopes (app permissions) for co-editors, and their spellings differ. The write scope uses the singular `coeditor` and covers Add or remove event co-editors. The read scope uses the plural `coeditors` and covers List coeditors. Each has an `:admin` variant, according to the classic scopes reference in the partner-built Zoom plugin in `anthropics/knowledge-work-plugins`.